**Q: Is it safe to save the cursor from an `events/subscribe` response while webhook deliveries are still in flight? Could I skip events?**

It is safe. In the Model Context Protocol (MCP) Events extension (SEP-3415, created 2026-10-05, status Final), the response `cursor` is a watermark: a position at or before which everything has been acknowledged or abandoned. With deliveries in flight, it stays at or behind the upstream head and does not advance past unacknowledged events, so persisting it never skips anything.

The response includes it so that your cursor advances during quiet periods when no event POSTs arrive. Otherwise a long quiet stretch could leave you holding a cursor older than the upstream's retention window. For event types that do not support replay, it is `null`.